**Do I have to describe every argument too?**

So I spent a while polishing the main description of my Claude API tool, and I'm pretty happy with it. The arguments just have a type each. Is that enough, or am I missing something?

**Answer:** Add more. Best practice is to give each argument in the tool's `input_schema` (the JSON schema of the function's arguments) its own detailed `description`, in addition to the overall tool description. A `date_format` argument for a Python date function is a good model:

```python
"date_format": {
    "type": "string",
    "description": "A string specifying the format of the returned datetime. Uses Python's strftime format codes."
}
```

The type says only that the value is a string. The description says what the string controls and which format codes it uses.